**Q: My understanding is that the Klaviyo plugin for Claude isn't limited to looking up profiles, and that it has tools for changing them and for marketing subscriptions too. Correct?**

That's correct. The Klaviyo plugin in the Claude marketplace lists six profile tools. Two are for retrieval: `get_profiles` and `get_profile`. Two more, `create_profile` and `update_profile`, are named for creating and changing a profile. The last pair concerns marketing subscription in both directions: `subscribe_profile_to_marketing` and `unsubscribe_profile_from_marketing`. Profiles also appear in the listing's description of the Klaviyo plugin, which names "profile insights" among the things a user can ask for.